**Letting developers reach Vertex AI from Claude Code with a Google account**

Developers can authenticate Claude Code with a Google account that has access to the project, and the admin registers nothing new, since the OAuth client made for Claude Desktop is reused. Two hosts have to be reachable: `accounts.google.com` from the developer's browser and `oauth2.googleapis.com` from the terminal. Anyone running a Claude Code version older than 2.1.340 has to supply personal Google Cloud credentials. On the **Connection** page of the Enterprise Admin Console, this option is **Vertex AI** with **Interactive sign-in**, known as in-app Google sign-in.